`https://api.anthropic.com` is the audience value in the SPIFFE examples for Claude API federation, and it must match in two places. One is the `audience` field of the Anthropic federation rule, which should always be set. The other is the request for the JWT-SVID (the workload's signed token), made either by spiffe-helper or by a direct SPIFFE Workload API call. With the two values identical, Anthropic rejects SVIDs that were issued for other relying parties. In Python with py-spiffe, the fetch side reads:

```python
from spiffe import JwtSource

AUDIENCE = "https://api.anthropic.com"

jwt_source = JwtSource()
svid = jwt_source.fetch_svid(audience={AUDIENCE})
```